Auction-catalogue descriptions come from a Claude pipeline whose eval did not run cleanly: some calls failed and others were cut short. The developer considered scoring them all as zero, then considered deleting them, and liked neither.

The hillclimb report keeps such attempts visible without scoring them. In `state.json` (schema `hillclimb/v2`), each variant, one version under test, may have an `errors` field of this shape:

```ts
errors?: { total: number, by_class: { [cls]: number }, truncated: number }
```

It covers failed attempts from `errors.jsonl` together with rows marked `status:truncated`. `by_class` maps each class of error to a number, alongside the `total` and `truncated` counts. The report shows a "WARNING N not scored" badge for them, and they are excluded from the means, so an average describes only the attempts that were scored.